A developer building a warehouse inventory assistant uses Claude Models on Google Cloud (Anthropic managed). On the workspace's **Data retention** page in the Claude Console, he selects the **Enterprise Frontier Safeguards** card, picks his Cloud Storage bucket under **Sealed Safety Data storage**, and clicks **Save**. The save fails.

On this platform, Enterprise Frontier Safeguards (EFS, beta) also needs a bucket under **Safety Case and Transcript storage**, and the save fails without one. That setting chooses where Transcripts and Safety Cases go. They aren't sealed, so his team can read them.

If the page shows the setting, he can select the same bucket there and save again. If the page doesn't show it, he should contact his Anthropic account team before he saves.